The `multiagent` block on a Claude Managed Agents (beta) agent holds its settings for subagents, workflows and the advisor model. Updating that block to move the agent from `coordinator` to `multiagent_20261001` has no effect on sessions that already exist. The new block is used by a session created after the update, so the order is to update the agent first and create the session second. The `multiagent_20261001` type is available on the Claude API, Claude Platform on AWS and Claude Models on Google Cloud (Anthropic managed), and not on Amazon Bedrock.